**Q: I figure I can edit `my_agent.py` in Agent Battle to give my bot a longer run or a better spawn point. Does that work?**

It doesn't. In Anthropic's Agent Battle workshop, the 5-minute cap and the start position are fixed by the bot and enforced by the leaderboard, not by anything in `my_agent.py`.

A run begins with this command:

```bash
python3 my_agent.py
```

If setup created `.venv/`, run `source .venv/bin/activate` first in any new terminal, or `python3` won't see the installed dependencies. Every run lasts 5 minutes and posts to the leaderboard. You can run as many times as you want, but runs don't sum, and only your best 5-minute run counts.